# Style guide for writing Inference hooks tool rules

Rule authors for our AI security server follow these conventions. They apply to tool call frames in Inference hooks (a Claude Enterprise feature), where each `tool_use` block has a `tool_name`, an `input` and a `tool_info` object.

**Compare `tool_type` as a whole string.** It is the versioned type of a tool that Anthropic defines.

```python
# Do
info.get("tool_type") == "web_search_20250305"
# Don't
info.get("tool_type", "").startswith("web_search")
```

Neither a name nor a date should be parsed out of it.

**Don't key on `toolset_name`.** It names the server or group that a tool belongs to, and it isn't a stable identifier.

**Use `tool_info.type` with its exact meaning.**

| Value | Who runs or provides the tool |
| --- | --- |
| `"platform"` | The Claude API, while serving the request |
| `"application"` | Anthropic, as part of the requesting application |
| `"third_party"` | A server Anthropic knows of (connector, MCP server), which doesn't imply vetting |
| `"client"` | Anyone else, usually the application calling Claude |

A new value gets a verdict like any other call. Don't raise an error, and don't look for companion fields.

**Join deny conditions with `or`.** A rule that denies only when the name and the type and the toolset all match fails open as soon as one of them differs or is missing. Any one match should trigger the denial. When the concern is content, scan all of `input`, which is independent of labels.

**End every rule set with a default.** The protocol fixes the fields but not the values a given tool arrives with. Those can vary by Claude product, by conversation and over time.

**Check against real traffic.** Log incoming `tool_name` and `tool_info` values and review them on a regular schedule.